**Two quick ones on Claude Tag: are our Slack chats used for training, and when does the data go away?**

On training: by default, Anthropic doesn't use your Slack conversations with Claude Tag, the Claude app that works in Slack channels, to train its models. Anthropic's model training policy at https://privacy.anthropic.com/en/articles/7996885-how-do-you-use-personal-data-in-model-training explains when data is used.

On retention: Claude Tag data stays stored until an admin action deletes it. The thing to check is whether your organization has had a retention period set for sessions, because that bears on how long the data is kept.